# Code review: running Claude's tool calls through an MCP server

This review covers a Python client built on the Model Context Protocol (MCP) Python SDK 2.4.0 or higher and Anthropic's Messages API. A `tool_use` block is Claude's request to run a tool, and a `tool_result` block is the client's answer. The submitted code was:

```python
result = await self.client.call_tool(tool_use.name, tool_use.input)
tool_results.append(
    {"type": "tool_result", "tool_use_id": tool_use.id, "content": result.content}
)
```

**The call itself is right.** `call_tool` takes the name and input from the `tool_use` block, and it validates what comes back against the declared schema.

**The content is in the wrong format.** `result` is an MCP `CallToolResult`, and MCP content blocks are not Messages API content blocks. Pass the result through a converter first. The revision below calls it `tool_result_content`: it builds Anthropic blocks such as `{"type": "text", "text": block.text}` from the MCP blocks.

**The converter must filter empty text.** A text block with an empty string is rejected by the Messages API. After conversion, apply `content = [block for block in content if block.get("text") != ""]`.

**A rejected call ends the query.** `call_tool` can raise `MCPError`, and nothing here catches it. Such a call is the model's mistake to correct, and each `tool_use` still needs a matching result. Return a failed `tool_result` with the same ID and move on to the next tool call.

```python
try:
    result = await self.client.call_tool(tool_use.name, tool_use.input)
except MCPError as error:
    tool_results.append(
        {
            "type": "tool_result",
            "tool_use_id": tool_use.id,
            "content": f"Tool call {tool_use.name} failed: {error}",
            "is_error": True,
        }
    )
    continue

tool_results.append(
    {
        "type": "tool_result",
        "tool_use_id": tool_use.id,
        "content": tool_result_content(result),
        "is_error": bool(result.is_error),
    }
)
```

`MCPError` is imported from the `mcp` package.